**I assumed Claude could pull a company's last quarter from what it already knows. Does the earnings-analysis skill in anthropics/financial-services allow that?**

No, the skill forbids it. The workflow file of the earnings-analysis skill, part of the earnings-reviewer plugin in Anthropic's anthropics/financial-services repository, calls using outdated earnings data "the #1 mistake in earnings analysis." Its reasoning is that training data is outdated. It therefore tells Claude never to use earnings data from training and not to rely on its knowledge cutoff, the point where a model's training data ends. One of its lines reads "NEVER USE EARNINGS DATA FROM TRAINING - IT IS OUTDATED." Claude is instructed instead to search actively for the most recent earnings materials and retrieve them.